**I assumed `country` and my own customer ID sit next to `name` in the JSON when I create a Claude API user profile. Is the body flat?**

It isn't flat. In a request to the beta Create User Profile endpoint (`POST /v1/user_profiles`), `name` and `metadata` are top-level, while account status, country, entity type, onboarding time and your platform's own reference ID are nested under `external_user_details`:

```json
{
  "external_user_details": {
    "account_status": "active",
    "country": "US",
    "entity_type": "business",
    "onboarded_at": "2024-11-02T08:15:00Z",
    "reference_id": "user_12345"
  },
  "metadata": {},
  "name": "Example User"
}
```

Every nested field is optional. The exception concerns the legacy beta headers `user-profiles-2026-03-24` and `user-profiles-2026-08-18`: they don't accept `external_user_details` and take a top-level `external_id` instead (plus `external_user_onboarded_at` under `user-profiles-2026-08-18`).